**Q: I asked Claude "what hooks should I use?" with the claude-code-setup plugin installed, and it gave suggestions that fit my repo. Where do those come from, and what happens if my toolchain is unusual?**

They come from the claude-automation-recommender skill in the claude-code-setup plugin, which lives in the GitHub repository anthropics/claude-plugins-official. The skill includes a reference file, `references/hooks-patterns.md`, that maps files detected in a codebase to recommended Claude Code hooks, which are commands that run automatically in response to Claude Code events. A `tsconfig.json`, for instance, points to a type-checking hook.

The file describes its entries as common patterns. For tools or frameworks it does not list, it tells Claude to use web search to find suitable hooks, so an unusual toolchain is not limited to the listed entries.